On the build server of a language-learning app there is `curl` but no SDK, and the maintainer wants an agent to review code from there.

With Claude Managed Agents (beta header `managed-agents-2026-04-01`), the setup takes two requests, given an environment ID. The first creates the agent with its model, system prompt and tools. The second starts a session that points at the agent and mounts the repository.

```bash
HEADERS=(
  -H "Content-Type: application/json"
  -H "x-api-key: $ANTHROPIC_API_KEY"
  -H "anthropic-version: 2026-10-21"
  -H "anthropic-beta: managed-agents-2026-04-01"
)

curl -X POST https://api.anthropic.com/v1/agents \
  "${HEADERS[@]}" \
  -d '{
    "name": "Code Reviewer",
    "model": "claude-opus-5-6",
    "system": "You are a senior code reviewer. Be thorough and constructive.",
    "tools": [
      {
        "type": "agent_toolset_20260401",
        "default_config": { "permission_policy": { "type": "auto" } },
        "configs": [
          { "name": "web_fetch", "enabled": false },
          { "name": "web_search", "enabled": false }
        ]
      }
    ]
  }'

curl -X POST https://api.anthropic.com/v1/sessions \
  "${HEADERS[@]}" \
  -d '{
    "agent": { "type": "agent", "id": "agent_abc123", "version": 1 },
    "environment_id": "env_abc123",
    "async_tools": { "type": "enabled" },
    "title": "Code review session",
    "resources": [
      {
        "type": "github_repository",
        "url": "https://github.com/owner/repo",
        "mount_path": "/workspace/repo",
        "authorization_token": "ghp_...",
        "checkout": { "type": "branch", "name": "feature-branch" }
      }
    ]
  }'
```

The order is fixed, since the session needs the `id` that the first call returns. The `auto` policy can pause a call for approval; on an unwatched run, answer `deny`, and never `allow` every paused call.